# Finding outdated request fields before a Claude Haiku 5.5 upgrade

Several required changes for Claude Haiku 5.5 correspond to literal strings in Messages API code, so a text search produces a first worklist:

```bash
grep -rnE 'temperature|top_p|top_k|budget_tokens|computer_20250124|code_execution_20250522|text_editor_' .
```

Treat each kind of hit as follows.

1. **`temperature`, `top_p`, `top_k`:** these are sampling parameters. Delete all three from requests bound for Claude Haiku 5.5.
2. **`budget_tokens`:** this belongs to `thinking: {"type": "enabled", "budget_tokens": N}`, which Claude Haiku 5.5 answers with a 400 error. Write `{"type": "adaptive"}` in its place.
3. **`computer_20250124`:** switch to the `computer_toolset_20260801` toolset. Deployments on Amazon Bedrock can use `computer_20251124` too.
4. **`code_execution_20250522`:** in code written for Claude Haiku 3.5 or Claude Haiku 3, upgrade to `code_execution_20250825` or a later version.
5. **`text_editor_`:** for those same older models, the text editor tool should become `text_editor_20250728`.

A search by name misses problems that live in logic, so read the code for these:

- **No `thinking` field at all.** Claude Haiku 5.5 runs such a request with adaptive thinking. Any handler that assumes the first content block is the answer should filter blocks by `type`.
- **A trailing assistant message.** Appending an assistant turn for the model to continue is called prefill. Rework the request so that `messages` ends with a user turn.
- **Strict string comparisons in tool handlers.** When coming from Claude Haiku 3.5 or earlier, an exact match on a tool call's string parameter has to tolerate a trailing newline.